Every single citation in the draft is marked as needing a check, and a note at the top says nothing was verified. Farah, a solo regulatory lawyer who installed the tool this morning, wonders whether she broke something.

She didn't. The `regulatory-legal` plugin in Anthropic's claude-for-legal repository behaves this way when no research tool is connected: every cite is tagged `[verify]`, and the reviewer note above each deliverable records that sources weren't verified. The plugin works either way.

Its README nonetheless advises, "Connect a research tool first — the citation guardrails depend on it." With one connected, the plugin does more of the verification for her, because citations retrieved through the tool are tagged with their source and can be traced back. Until then, Farah checks each `[verify]` citation against a primary source herself.